The office manager at an architecture studio installs a materials-specification tool's connector for all her colleagues in Claude, then emails the vendor: she was never offered the shortcut for creating an account. The vendor's developer suspects a bug.

This is expected behavior for sign-up from your connector, part of signing in with Claude (beta). Someone who adds a connector for their whole Team organization sees no **Continue with Claude** dialog box. The members see it later, when they first connect.

If her colleagues don't see it either, the developer can ask how their sign-in is handled. Claude displays no dialog box when an admin manages how members sign in to the connector.